# Trust and custom connectors in Claude

Connectors link Claude to outside services through Model Context Protocol (MCP) servers, and they don't all come with the same assurance. The Connectors Directory holds two kinds: some of its connectors are verified by Anthropic, and the others are community connectors. A third case sits outside the directory. When you add a remote MCP server yourself by its URL, as a custom connector, Claude is connected to an unverified service. Custom connectors are available on Free, Pro, Max, Ultra, Team, and Enterprise plans.

The lack of verification matters because of what a remote server provides. Its tools can let Claude read data from applications, and they can also let Claude create, modify, or delete data and take actions on your behalf. Connecting a server therefore grants more than a view of your information.

Several precautions follow from this reach, and they apply before you connect:

- **Check who runs the server.** Limit your connections to servers from trusted organizations.
- **Read the permission scopes.** Authentication is the point where the server requests its scopes, so review each one carefully.
- **Watch the tools.** Monitor for unexpected changes in how the tools behave.

A server can also turn out to be malicious. Anthropic asks that malicious MCP servers be reported to its Bug Bounty Program, which is found at https://www.anthropic.com/responsible-disclosure-policy.